**From a pilot machine to fleet files in Claude for Government**

Once a single copy of Claude Desktop is connected to Claude for Government, the agency's management system needs files that carry the configuration to the rest of the fleet. The pilot machine can generate them. Go back to the window where the bootstrap address was entered, Configure Third-Party Inference under the Developer menu, and use Export.